Knowing how many notes a HubSpot contact has says nothing about whether they contain "urgent / ASAP / deadline / budget approved". To test for those keywords, Claude has to retrieve the text of the notes by way of the contact → notes association, since the count by itself cannot trigger the check. Keyword matches join lead age and stage duration as the inputs to the urgency dimension of lead-triage, the lead-scoring skill in Anthropic's small-business plugin.